# Connector, Personal Connector, Connection: Three Claude Tag Terms

Claude Tag, the Claude app in Slack, uses three similar words for different things.

| Term | What it is | Where it appears |
| :- | :- | :- |
| Connector | A service Claude Tag reaches with a credential of its own | **Claude's connectors** tab under **Claude's access** |
| Personal connector | A tool on a person's own claude.ai account | Customize > Connectors (`claude.ai/customize/connectors`) |
| Connection | A gateway, cloud role, or authorization server reached with a token | Federated access pages and their console screens |

**Connector.** An Owner or a Claude Tag admin adds it. Inside are one or more credentials, an API key for the service being one example. No user owns those credentials: they belong to the agent identity, the set of service accounts that Claude acts with.

**Personal connector.** You add it yourself. Gmail, Google Drive, and a custom MCP server are examples. Your personal connectors apply in your one-to-one DMs with Claude. In a channel, Claude can use them too, for your own tasks and after you allow it.

**Connection.** The distinguishing feature is that Claude presents a token instead of a stored key. The word shows up in the context of federated access.

To sort an unfamiliar case, ask who added it and whose credential it carries. A service key that an admin stored for Claude Tag is part of a connector. A mailbox that you linked to your claude.ai account is a personal connector. A cloud role that Claude reaches with a token is a connection.